**`listen.trusted_proxies` and relayed traffic**

`listen.trusted_proxies` in `gateway.yaml` affects which client address the Claude apps gateway resolves. When a load balancer, port-forward, or tunnel relays traffic and isn't on that list, the gateway sees the relay's address, which is usually private. Traffic arriving that way escapes both the runtime warning about public clients and an `allow_cidrs` list of private ranges. List the relay in `listen.trusted_proxies` if it belongs there. Regardless of that setting, keep the gateway and everything in front of it unreachable from the public internet.